Seeing a gateway's own models in Claude Code's model list depends on the version in use. From 2.1.126 through 2.1.128, it happened automatically whenever `ANTHROPIC_BASE_URL` was aimed at an Anthropic-compatible gateway, with the list coming from the gateway's `/v1/models` endpoint. Starting with 2.1.129, users have to opt in before the `/model` picker performs this discovery, and they do so by setting `CLAUDE_CODE_ENABLE_GATEWAY_MODEL_DISCOVERY=1`.